**Sessions, memory, routines, and artifacts in a channel removal**

Removing a Slack channel through the Claude Tag API, a beta for Claude Enterprise organizations, deletes the channel's Claude Tag sessions along with their transcripts, and running sessions are included. It deletes the channel's memory, meaning what Claude keeps about the channel between sessions. The channel's routines, which are scheduled tasks, are deleted too, as are the artifacts published from the channel.